A developer at an e-learning company sees `completed` in a record about a security control and is tempted to turn it into a green "pass" mark. Her converter draft writes the value into the schema's `status_id` attribute. The record is an `org_security_control_attestation_updated` activity, a Security posture activity from Anthropic's Compliance API, being mapped to Open Cybersecurity Schema Framework (OCSF) 1.6.0.

Anthropic's mapping rules this out. The activity's `status` must not be mapped to `status_id` or to any pass or fail value. An attestation is a person's statement about a control, and it does not report the result of a check.

The correct home for `status` is `entity.data.status`, where it is copied unchanged as the attestation's value:

```json
{
  "entity": {
    "data": { "status": "completed" }
  }
}
```

She should remove the pass/fail translation from the converter and keep the value as written.